`custom_id` is the label that a developer gives each request in a Claude API Message Batch, and the Ruby SDK exposes it on every result entry as `entry.custom_id`. It ties a result to the request that produced it. Because results arrive in any order, `custom_id` is the key to store them under.

```ruby
results = {}
client.messages.batches.results_streaming(batch.id).each do |entry|
  results[entry.custom_id] = entry.result
end
```